**Q: My Claude ticket classifier keeps mixing up categories that sound alike. I do have some labeled tickets. How can I put them to use?**

Retrieve the most similar ones and show them to Claude with each new ticket. This is retrieval-augmented generation (RAG), and the Claude Cookbook guide "Classification with Claude" adds it to its Claude Haiku 5.5 insurance classifier to reduce confusion between similar categories. There are three steps:

1. **Embed.** All 68 training tickets are converted into vector embeddings, numeric representations used for similarity search, with VoyageAI's embedding model.
2. **Search.** For each new ticket, cosine similarity identifies the 5 most similar training examples.
3. **Augment.** Those examples are included in the classification prompt sent to Claude.

A VoyageAI API key is optional for following the guide, because its embeddings are pre-computed.